**Questions from multilingual users about Claude's voice mode**

*Which languages can I speak with Claude?*
Voice mode, the feature for spoken conversations with Claude, supports the languages below on all plans, across Claude Mobile, Claude Desktop, and the web. All of them except English are in beta. They are grouped loosely by region here.

- Western and Southern Europe: Catalan, Dutch, English, French, German, Greek, Italian, Portuguese, Spanish
- Northern Europe: Danish, Estonian, Finnish, Latvian, Norwegian, Swedish
- Central and Eastern Europe: Belarusian, Bosnian, Bulgarian, Croatian, Czech, Hungarian, Macedonian, Polish, Romanian, Russian, Serbian, Slovak, Slovenian, Ukrainian
- Middle East and Africa: Amharic, Arabic, Egyptian Arabic, Hebrew, Persian, Swahili, Turkish
- South Asia: Hindi, Kannada, Marathi, Tamil, Telugu, Urdu
- East and Southeast Asia: Cantonese, Chinese (Mandarin), Indonesian, Japanese, Korean, Malay, Tagalog, Thai

*My phone is set to Polish and I haven't picked a voice language. What happens?*
Voice mode may start in Polish, since it may follow the device's language until you make a choice.

*I chose Spanish for voice and later changed the app's display language to English. Does the voice follow?*
It doesn't. A voice language that you've chosen is unaffected by the display language.

*Can I change languages partway through a conversation?*
Yes. Ask Claude to switch languages while the voice conversation is under way.

*Will the same voices be offered in every language?*
Each language has its own voices.

*What if the person I need to talk to is standing in front of me and speaks another language?*
For an in-person conversation like that, use live translation on your phone.